The risk of hallucination in L'Oréal's conversational analytics system had been tracked by the team and mitigated, said Thomas Menard, the company's Head of Agentic Platform and LAB. The system, which answers employees' natural language data questions, addresses accuracy through its structure. Purpose-built agents receive the particular query types they were made for, and Claude runs the overall workflow and combines what they return. The Claude case study on L'Oréal credits this multi-agent architecture with helping to mitigate accuracy issues.